**`claudeCodeProcessWrapperEnabled`**

`claudeCodeProcessWrapperEnabled` is the key in the configuration of Claude Desktop on 3P that turns on the corporate launcher, the organization's program for starting Claude Code. Set to `true`, it lets Code sessions start through the launcher. Without it, Claude Desktop starts Claude Code directly. When the device's managed profile sets `bootstrapUrl`, the organization's bootstrap server also has to return `claudeCodeProcessWrapperEnabled`, because a bootstrap response that omits the key switches the launcher off.